Three out of three summaries per session came from prompts above 100,000 tokens when Anthropic left the trigger at its 150,000-token default on Claude Haiku 5.5 (October 21, 2026, Messages API). That size is where the model's long context prices begin. A shorter prompt for the reply does not change the rate for the summary, because compaction at a token threshold, which condenses a long conversation, prices the summary by its prompt and the reply by its prompt.